**Per-installation identifier in Claude for M365**

The per-installation identifier is the last-resort chat history identity of Claude for M365 in third-party platform deployments without a Claude account. The add-in normally hashes the Microsoft Entra ID sign-in from Office. Office builds that lack nested app authentication cannot supply that sign-in, and other builds sometimes fail to. The add-in then uses the hash it last saved in local storage. Only if Office has not supplied the sign-in since that local storage was created does the per-installation identifier apply. It is the same random device identifier carried by model requests, feature-flag requests, and usage events.